**Reference: Tools Listed for the Eddie AI Plugin**

The Claude marketplace listing for Eddie AI, a plugin that builds edits from interview footage, names the plugin's tools without describing each one. The groupings below follow the wording of the tool names.

**Tools that begin with `add_`.** Seven listed tools share this prefix: `add_break`, `add_brolls`, `add_captions`, `add_comment`, `add_graphic`, `add_music_track` and `add_watermark`.

**Edits and sequences.** This group holds `create_edit_result`, `create_video_sequence`, `append_to_edit`, `analyze_edit` and `delete_edit`, together with two tools whose names refer to segments, `crop_segments` and `animate_segments`.

**Export.** Two listed tools begin with `export_`, namely `export_edit` and `export_selects`.

**Multicam footage.** Multicam footage is material shot of one scene by several cameras. The tools that name it are `create_multicam_group` and `assign_media_to_multicam_group`.

**Transcripts.** A transcript is the written text of what is said in the footage. The listing includes `find_transcript_segments` and `correct_transcript`.

**Other listed tools.** Four more names fall outside the groups above. They are `detect_beats`, `find_stock_broll`, `build_document` and `create_recipe`. The "broll" in `find_stock_broll` and `add_brolls` refers to B-roll, the supplementary footage that is cut in around the primary footage of an edit.